**The Ineligible badge**

**Ineligible** is a badge that the Claude Console can put on a workspace's **Enterprise Frontier Safeguards** card. You may meet it on the Data retention page when you try to turn on this beta feature for a Claude Platform workspace. The badge has a tooltip, which states why the card is marked that way and tells you what to do about it.